**Turning a one-task async agent into a conversation**

An agent that takes further instructions after its first task needs somewhere to keep the user's words. In the sample Python loop for async tools on the Claude Messages API (slow calls answered as running, with the outcome sent later), appending the text to the last message doesn't fit, since that message gets rebuilt on the assumption that it holds tool results only. The program was written for one user message, sent at the start. Store new text apart from the results, and give the job of building each `user` message to `add_results`.